**Welcome note: why our CI script has no credentials in it**

Hi Tomasz,

You asked how `your_script.py` authenticates to the Claude API when the constructor is empty. Our GitHub Actions job uses Workload Identity Federation (WIF): GitHub signs an OIDC identity token for the run, and the Anthropic Python SDK exchanges it for a short-lived access token. The script looks like this:

```python
import anthropic

client = anthropic.Anthropic()

message = client.messages.create(
    model="claude-opus-5-6",
    max_tokens=1024,
    messages=[{"role": "user", "content": "Hello, Claude"}],
)
print(next(block.text for block in message.content if block.type == "text"))
```

Leave `anthropic.Anthropic()` without arguments. It picks up its federation settings from the job environment, where it looks for these names:

- `ANTHROPIC_FEDERATION_RULE_ID` holds the `fdrl_...` ID of the rule that decides which runs are trusted.
- `ANTHROPIC_ORGANIZATION_ID` holds our organization's UUID.
- `ANTHROPIC_SERVICE_ACCOUNT_ID` holds the `svac_...` ID of the service account.
- `ANTHROPIC_WORKSPACE_ID` holds a `wrkspc_...` ID, and it is required whenever the rule covers multiple workspaces.
- `ANTHROPIC_IDENTITY_TOKEN_FILE` holds the path to GitHub's token, for example `/tmp/gha-jwt`.

If you add a new workflow, build it the same way. Give it a `permissions` block with `id-token: write` and `contents: read`, and put the five variables under the job's `env`. The steps then run in order: `actions/checkout@v5`, a step that fetches GitHub's OIDC token into the file, and finally `pip install anthropic` and `python your_script.py`. The fetch has to come before the script, since the SDK reads that file.

The last line of the script finds the first content block whose `type` is `"text"` and prints the reply from `claude-opus-5-6`.